A build pipeline for an open-source charting library submits hundreds of example descriptions to Claude as a background job, then has to hold the next step until they are ready. The first attempt checks the status in a tight loop with no pause, flooding the build log with thousands of identical lines.

For the Message Batches API on Claude Platform, a check every 60 seconds is a workable rhythm, since most batches complete within 1 hour and the maximum is 24 hours. In the TypeScript SDK:

```typescript
let batch;
while (true) {
  batch = await client.messages.batches.retrieve(messageBatch.id);
  if (batch.processing_status === "ended") break;
  await new Promise((resolve) => setTimeout(resolve, 60_000));
}
```

`messageBatch` is the object returned by `client.messages.batches.create`. Each pass fetches the batch again, leaves the loop when `processing_status` is `"ended"`, and otherwise waits 60,000 milliseconds. Declaring `batch` outside the loop keeps the final state available afterward.